**Choosing the SSH client on devices**

The first step of an SSH remote session in Claude Desktop on third-party (3P) is the connection to the host that the user picks, where the Claude Code engine will run. That connection can go through OpenSSH on the device or through the SSH client built into Claude Desktop. An administrator who wants to decide which client devices use works with two settings, `sshTransport` and `sshClientPath`. The feature is available in Claude Desktop 1.40609.0 and later versions.